An engineering lead at a recruiting agency is deciding how the team should connect its tools to Zoom. He has heard of building a single Node.js backend on Rivet and wants to know whether his project is a good fit.

The "Rivet Event-Driven API Orchestrator" guide in the partner-built Zoom plugin for Claude recommends the pattern in three cases:

1. One service needs both event-driven workflows and API calls.
2. The developer wants to reduce custom OAuth and webhook boilerplate.
3. The project composes multiple Zoom surfaces (Team Chat, Meetings, Users, Phone, Video SDK API).

His planned service reacts to events, makes API calls, and touches both Meetings and Team Chat. That matches the first and third cases. If his team also wants to write less of its own OAuth and webhook code, the second case applies too.